**Finding out why a site shows up poorly on Google**

A site owner whose pages do not appear well in Google results may want to know the cause and where to begin. One plugin in the Claude marketplace addresses this need. By its listing's account, Claude goes through each page of the site in turn, singles out "the one thing to fix first", and drafts replacement titles and descriptions ready for pasting. The plugin is Pagespool's Website SEO Audit.